A cached prompt prefix on the Claude API can outlive its nominal lifetime, as long as requests keep hitting it. Each hit renews the entry's timer, and the developer pays nothing extra for that renewal beyond the normal price of the read. The mechanism behind this is the cache read itself. Whether an entry was written with the default 5-minute time-to-live (TTL) or with `"ttl": "1h"` in its `cache_control` marker, reading it refreshes the clock in the same way.